A man who runs a monthly coffee delivery club bills his members through Paytm on a recurring basis. He has heard that Claude can be connected to look at orders and refunds, but his members mostly ask about their ongoing plans, and he wants to know whether anything else is on offer.

Paytm Payment Gateway on the Claude marketplace, which connects a Paytm merchant account to Claude, goes beyond its order, payment link, refund and settlement tools. It offers three more:

```
fetch_payment_options
fetch_card_bin_details
fetch_subscription_status
```

The last of these, `fetch_subscription_status`, is the one whose name matches his concern about members' subscriptions. The other two are named for payment options and for card BIN details. With these three included, Paytm Payment Gateway provides 12 tools in total, each beginning with the prefix `fetch_`.